Before ordering constructs, a molecular biologist who expresses proteins in E. coli wants to know whether the product will really start with the residue on paper, and whether anything hints at poor expression. The developability checks reference in Anthropic's Binder Gauntlet skill, which designs and checks de novo miniprotein binders, addresses both. The N-terminal Met is retained unless residue 2 is small (G, A, S, C, T, P or V), and this affects the actual N-terminus of an E. coli product. Q or E at position 1 is flagged for pyro-Glu formation. A free cysteine, detected as an odd Cys count or an unpaired Cys in the model, is flagged for scrambling and dimerisation. Runs of 4 or more consecutive identical or same-charge residues, or SEG-style low complexity, are flags for expression and non-specific binding.